**What does the code exchange look like in a Zoom OAuth callback, and what does `invalid_grant` tell me?**

In the Zoom plugin's token-lifecycle guide (anthropics/knowledge-work-plugins), the example `/callback` handler reads `code` from `req.query` and POSTs it to `https://zoom.us/oauth/token` with `grant_type: 'authorization_code'` and `redirect_uri`. An `invalid_grant` error means that the code expired (error 4733) or was already used, so the handler asks the user to re-authorize. The guide abbreviates the request options as `...`.

```javascript
try {
  const response = await axios.post('https://zoom.us/oauth/token', {
    grant_type: 'authorization_code',
    code: code,
    redirect_uri: process.env.REDIRECT_URI
  }, ...);
  await saveTokens(response.data);
} catch (error) {
  if (error.response?.data?.error === 'invalid_grant') {
    res.send('Authorization code expired. Please re-authorize.');
  }
}
```